Working through AI Fluency for pK-12 Train the Trainer on Claude Academy, a history teacher named Gwen finds she can follow the workshop plan but wants more background. She is the kind of person who reads behind the lesson, and she would like a firmer grasp of the basics of AI fluency than she has now.

The course names an option for her: participants who want a deeper foundational understanding may also complete AI Fluency: Framework & Foundations. It is offered as an extra for those who wish to go further. It is also separate from AI Fluency for pK–12 Educators, which is the course educators are recommended to finish before facilitating. Gwen can add AI Fluency: Framework & Foundations to her preparation for the depth she is after.